A university department on the Claude Enterprise plan has a custom role for teaching assistants. The administrator, Leila, wants them to have a shorter model list than faculty and a lower ceiling on computation per response.

She can set both on the role itself:

1. Click the role to edit it, or click "Add role" to create one.
2. Select the "Models" tab.
3. Under Model access, switch each model on or off.
4. Click the gear icon next to a model and choose its maximum effort level.
5. Click "Save."

Leila may see models in the list that she can't switch on. Those are disabled at the organization level and can't be enabled for the role until they are turned on for the organization. Only models the role grants can be selected as its default model, and the role's effort cap can't exceed the organization's.